`anthropic.Stream` describes a raw stream from `create(stream=True)` in the `anthropic` Python SDK 1.x, and `AsyncStream` is its async counterpart. Objects from the `client.messages.stream()` helper have separate types, `MessageStream` and `AsyncMessageStream`, found in `anthropic.lib.streaming`. An `isinstance` check must use whichever type corresponds to the call that created the stream.

```python
isinstance(x, anthropic.Stream)                       # raw create(stream=True) stream
isinstance(x, anthropic.lib.streaming.MessageStream)  # client.messages.stream() object
```